`ANTHROPIC_PROFILE` is the environment variable that names the profile, a saved login from `ant auth login`, to authenticate with. In current Claude API SDKs, pointing it at a profile that doesn't exist is an error, and credential resolution does not fall through. Two older lines differ: the TypeScript SDK before 1.0 and the PHP SDK before 1.0 skip the missing profile.